In a Cowork (local mode) task set to ask before edits, Claude may be unable to write to connected folders, and the fix is for an administrator to add allow rules covering those folders. On the same computer, Claude Code's permission prompts show no always-allow choices, and allow, ask and deny rules from a developer's own settings files are ignored. One key in the HIPAA settings example from the anthropics/claude-code repository produces these effects: `allowManagedPermissionRulesOnly`.